The `builder` agent owns stage 3, the write stage, of Harness Loop by Thinh Le, a plugin in the Claude marketplace. A builder implements one slice of a settled technical design inside one area of the codebase. According to the listing, several builders run in parallel, one for each area, and all of them work against the same contracts.